**`permissions.denyInsteadOfPrompting`, MCP elicitation and the classifier billing notice**

`permissions.denyInsteadOfPrompting` stops two requests for an answer besides ordinary permission prompts. Claude Code cancels an MCP elicitation request unless an `Elicitation` hook answers it. Where the notice about billed classifier requests would open a dialog, Claude Code doesn't show it and denies the actions that need those requests. The key must be `true`, on Claude Code v2.1.319 or later.